A deputy general counsel at a construction company knows her team's negotiating habits by heart: what they ask for first, how far they will bend, and when a deal has to go up the chain. She wants an automated reviewer to follow those same habits and asks where to write them down.

In the Legal plugin for Claude, they go in the playbook, which is configured in a local settings file. The file defines three things:

- standard positions
- acceptable ranges
- escalation triggers

These correspond to her opening asks, her room to bend and her hand-off points. The playbook matters because the plugin works from it. The `/review-contract` command, for example, reviews contracts clause by clause against the configured negotiation playbook and returns GREEN/YELLOW/RED flags with redline suggestions. Even with a configured playbook, all outputs should be reviewed by licensed attorneys.